**I thought Claude forgets everything about me when a chat ends. Is that still so?**

No. Claude has a feature called Memory, which is what it remembers about you across conversations, such as your team, your projects and how you like to work. Memory fills in as you go, and you can read it or edit it at any time. If it isn't on yet, turn it on in Settings. Memory is one of a few features that carry context forward in Claude, along with Projects for one ongoing piece of work and Instructions for Claude, a short note in Settings that applies to every conversation.